**Q: Getting a 400 on Claude Sonnet 5.5 when I switch effort partway through a conversation. I run with `between_tools` thinking. Is switching unsupported?**

Switching is supported, but not in that thinking mode. On supported platforms, Claude Sonnet 5.5 lets you change effort, the control for token spending, mid-conversation with a per-message `output_config`. That route preserves the prompt cache.

Your error comes from `thinking: {"type": "between_tools"}`, the setting that has the model respond without thinking first. While it's on, a per-message `output_config.effort` at a different level returns a 400 error.

If you want effort to vary from turn to turn, use adaptive thinking, the model's default mode. If skipping up-front thinking matters more, keep `between_tools` and drop the per-message level changes.